**Is there an `ant` command that just gives me my current credential so another program can use it? And what format does it come out in?**

The Anthropic CLI command for this is `ant auth print-credentials`. It hands the active credential to a subprocess or a raw-HTTP script, and the flag you pass decides the shape of the output:

| Invocation | Output |
|---|---|
| `ant auth print-credentials --access-token` | The bare access token, suited to curl's `Authorization` header |
| `ant auth print-credentials --env` | Variable lines in .env format (`KEY=value`) |
| `ant auth print-credentials` | The entire credentials JSON |

Pick `--access-token` for hand-written Claude API requests and `--env` when a child process should read the token from its environment. The flagless JSON form is not a token, and placing it in an `Authorization` header produces an empty response or an HTTP/2 protocol error.